An editor at an educational publisher is reviewing a student handout drafted by an AI tool. Every item is a step-by-step exercise with sentence starters and fixed choices, and he senses that students never get to think on their own terms.

The "student agency" check in the rubrics of Anthropic's k12-teacher-skills repository names the gap. It is one of three specific checks in the Rigor (`R`) bucket, which evaluates whether an output maintains grade-level cognitive demand. The check requires student-facing materials to include at least one open-ended or reflective prompt, not only guided or structured practice.

The requirement concerns the materials that students see, so he reads the handout itself. Guided practice can stay; the handout meets the check once at least one prompt is open-ended or invites students to reflect.